`/number_management/sms_consent/{consentId}/phone_numbers` is the Zoom Number Management API path that manages the phone numbers of an SMS consent policy. According to the Zoom plugin for Claude, it accepts three methods: GET lists the numbers assigned to the policy, POST assigns numbers to it and DELETE unassigns them.

```
GET    /number_management/sms_consent/{consentId}/phone_numbers  ListConsentPhoneNumbers
POST   /number_management/sms_consent/{consentId}/phone_numbers  AssignPhoneNumbersToConsent
DELETE /number_management/sms_consent/{consentId}/phone_numbers  UnassignPhoneNumbersFromConsent
```